After a full afternoon of checks, a developer at a clinic-software startup is stuck. Her tool's `_meta` is right, the remote custom connector is connected and on, nothing is **Blocked**, and her account has the unified Claude experience. Still, none of her MCP Apps shows on the **Artifacts** page.

One condition remains: the user's organization must have access to entry points, the tool marks that let Claude list an app for direct opening. She can test this by elimination. First she selects her connector at claude.ai/customize/connectors/yours, opens the three-dot menu and clicks **Refresh tools list**. Next she reloads Claude on the web. If no app of hers is listed even though every other condition holds, her organization may not have access. She should keep the app working without an entry point.